**Q: I was planning to diff old and new Claude Code managed-settings profiles straight from the Compliance API log. The records include the full settings, don't they?**

They don't. The Claude Compliance API tracks a managed-settings profile's lifecycle with three activity types: `org_claude_code_managed_settings_profile_created`, `org_claude_code_managed_settings_profile_updated` and `org_claude_code_managed_settings_profile_deleted`. The created and updated records point to a profile's contents only by identifier and version, and the settings document itself is not part of the activity record.

Also note that the updated type covers two kinds of change: the profile was renamed, or its settings document was replaced. All three types can be requested from `GET /v1/compliance/activities` with the `activity_types[]` filter, but they won't supply the text you need for a diff.